**Q: Setting a bucket on Google project data controls returns `storage_in_use`. Did I fill in the bucket fields wrong?**

That code concerns the bucket's availability. The Claude API beta endpoint Update Google-Managed Project Data Controls returns `storage_in_use` (HTTP 409) when the bucket is already in use or was in use recently. The fix is to name a different bucket.

Each region's entry in the `buckets` map of the `storage` control has two string fields. `bucket_name` is the bucket's Cloud Storage name, and `project_number` is the number, in decimal, of the Google Cloud project that holds the bucket:

```json
{
  "storage": {
    "type": "enabled",
    "buckets": {
      "us": { "project_number": "123456789012", "bucket_name": "another-bucket" }
    }
  }
}
```